**Where do Compliance Access Keys get made? Someone on my team pointed me to the page where we set up analytics, which sounded wrong.**

Your teammate has the right page. Both Compliance Access Keys and Analytics API keys are created on the API settings page in claude.ai, at `claude.ai/admin-settings/api-access`. In the interface it appears as **API** under **Organization settings**.

Sharing a page doesn't make the two keys interchangeable. An Analytics API key is for the Claude Enterprise Analytics API, and it does not work with the Compliance API. For the Activity Feed, chats, files, projects, sessions, users, organization metadata or organization settings, create a Compliance Access Key, whose value begins with `sk-ant-api01-`. A primary owner or organization owner can create it.